Rafael administers Claude for a large agency that keeps a workspace per client project. One tracing backend collects spans from a list of 800 workspaces, and his attempt to send a revised list is refused.

The backend is a telemetry destination in the Claude API, and its workspace scope determines whose spans it receives. The beta Update a Telemetry Destination endpoint, `POST /v1/organizations/telemetry_destinations/{destination_id}`, sets a new scope through the `workspaces` parameter, in the same form used when creating a destination. The field can't be `null`.

Rafael has hit a limit of that parameter. While the destination's list has more than 750 workspaces, the API refuses any update that changes the scope's type or that sends `workspace_ids`. His list of 800 is above that threshold, so both kinds of change are refused. An update that omits `workspaces` keeps the stored scope.